A partnerships manager learns that her company is consolidating its chat helpers and asks what should happen to one that another business operates.

The support-desk example in Anthropic's anthropics/single-agent-loop-kit repository includes such a case. In its as-tool plan of 2026-10-09, the `claims` subagent got the verdict `keep`. It was flagged, not edited, and its handoff stays. The plan gives two reasons: in the example scenario it is run by the insurer Harbor Mutual, not by Tamberwick, and it must hold the conversation with the customer itself over several turns.

The second reason is not fully settled. The requirement that the claim record be the customer's own conversation with the insurer's agent appears only as a code comment at `subagents.py:67-70`, and the plan notes that this is not a contract it can read. It therefore asks Harbor Mutual to confirm the requirement.